After a change to a codebase, a team may want to execute just the tests that relate to that change. TestChimp, a QA platform for coding agents that is used from Claude, has a feature for this kind of narrowed test run. The Claude marketplace listing for TestChimp MCP says that it runs the feature and gives its name as Smart-Smoke.